A junior engineer at an events company is starting an app that decorates a presenter's video. Before drawing anything, she wants to know what to import and which features to declare at startup.

The camera mode quick start in the Zoom plugin, part of Anthropic's knowledge-work-plugins repository, begins by importing `zoomSdk` from `@zoom/appssdk` and calling `zoomSdk.config()` with `version: '0.16'`. Camera mode is the Zoom Apps SDK Layers API mode that overlays graphics on the user's own camera feed. The `capabilities` list covers the running context, opening and closing the rendering context, drawing and clearing participants, images and webviews, messaging, and the `onRenderedAppOpened` event:

```javascript
import zoomSdk from '@zoom/appssdk';

const config = await zoomSdk.config({
  capabilities: [
    'getRunningContext',
    'runRenderingContext', 'closeRenderingContext',
    'drawParticipant', 'clearParticipant',
    'drawImage', 'clearImage',
    'drawWebView', 'clearWebView',
    'postMessage', 'onMessage',
    'onRenderedAppOpened'
  ],
  version: '0.16'
});
```

The example keeps the returned `config`, because it later reads the camera frame size from it.